A homebrew-recipe assistant already has its own code for dispatching tools, and the developer has decided against the Python SDK's tool runner. Brewers should still watch Claude Opus 5.6 answer token by token while it calls those tools.

That pairing, per-token streaming with tools and no tool runner, is the case a manual loop serves:

```python
while True:
    with client.messages.stream(
        model="claude-opus-5-6",
        max_tokens=64000,
        tools=tools,
        messages=messages,
    ) as stream:
        for event in stream:
            if event.type == "text":
                print(event.text, end="", flush=True)
        response = stream.get_final_message()
    # check stop_reason, validate, run tools, extend messages
```

Every user-defined tool in `tools` should carry `"eager_input_streaming": True`, which streams its input as generated and ends server-side validation of it. Three jobs now belong to the application: validating tool inputs, acting on each stop reason, and appending the assistant turn and tool results to `messages`.